A script that screens an aquarium-supply marketplace's wholesale clients for no-retention service is moving from a developer's laptop to an automated job on the company's servers. Which login should the job use?

The script performs the zero data retention (ZDR) eligibility check for end customers, the platform's own customers, on Claude Platform. The right credential depends on where the code runs:

| Where it runs | Credential |
|---|---|
| Your own machine | CLI sign-in |
| A workload | Workload Identity Federation token with the `workspace:developer` scope |

CLI sign-in suited the laptop phase. The automated job is a workload, so it switches to a Workload Identity Federation token scoped to `workspace:developer`. In both setups the credential needs the developer role or higher, which the developer should confirm before scheduling the job.